A publishing house's editors have started using Cowork's features right inside claude.ai chat, and the managing editor wants to see how often the house-style skill gets used there.

That mode is called Chat and Cowork unified, and the Claude API's Get Skill Usage endpoint (`GET /v1/organizations/analytics/skills`) reports it in the optional `chat_cowork_unified_metrics` object. It covers skill use recorded while members had the mode turned on, split into `chat` conversations and Cowork `sessions`:

```json
"chat_cowork_unified_metrics": {
  "chat": { "distinct_conversation_skill_used_count": 0 },
  "sessions": { "distinct_session_skill_used_count": 0 }
}
```

The object is omitted from the response where Chat and Cowork unified is not available, so her developer's script should check that the key exists before reading it. A count is null in date-range mode where it cannot be computed. The endpoint needs a Claude Enterprise plan and an API key with the `read:analytics` scope.